**We already poll with the `ant` CLI and like it. Now our self-hosted Claude Managed Agents sessions need memory stores. Surely the CLI picks those up automatically?**

It does not mount them, and the session won't stop to tell you. A session that attaches a memory store still runs, but the agent finds nothing at `/mnt/memory/<store-name>/`, and nothing syncs back.

You can keep the CLI as the poller. Leave `ant beta:worker poll --on-work` running on the host, and inside the per-session sandbox run the SDK worker's `EnvironmentWorker.handle_item()` in place of `ant beta:worker run`. That method services one already-claimed work item without polling. In an `--on-work` container it needs no arguments, because the IDs, key and per-session secret fall back to environment variables. Memory stores also require Linux or macOS with a writable `/mnt/memory`.